The science reference of the `k12-lesson-differentiation` skill, in the anthropics/k12-teacher-skills repository, tells Claude how to find the lesson it will adapt. In Scenario A, a lesson was produced or discussed earlier in the conversation, so Claude is to use it directly and must not ask the teacher to share it again. In Scenario C, no lesson is present at all. Claude is then to ask before proceeding, inviting the teacher to paste the lesson, share a file, or give the grade, topic and standard.